More than 11,000 hours of skilled labor a year is what one registry program can require at a large health system, by the account in Anthropic's article on Carta Healthcare (April 8, 2026). The total builds from individual cases: 60 minutes for a routine one, and five or six hours for a complex one. Those hours go to trained staff who read charts, interpret what physicians wrote, reconcile documentation that conflicts and use clinical judgment when the record is unclear. This conversion of patient records into data fit for a clinical registry is called clinical data abstraction.